Facing a red review job late on a Friday, a junior developer rewords his pull request's title in the hope that a fresh run will come back green.

It will not work with the pull request review crew, the `pr-review-crew` quickstart in anthropics/claude-quickstarts. Editing the title or description reruns the crew in only two cases: the base branch changed, or the head, the latest commit of the pull request, has no review yet. A new title on a head that was already reviewed against the same base brings no new review.

An edit also never turns a failed crew job green. If the crew's last review of this head failed, the run started by the edit fails too.